# Design note: why command-sourced plugins in Claude Code have their own schedule

A marketplace entry in Claude Code has a `source` type that says where the plugin's files come from. With a `command` source, Claude Code runs a command that prints a directory, and it derives the plugin's version from a hash of what the command produced.

That printed directory is a snapshot: it reflects the tool's state at the time the command ran. For that reason these plugins do not wait for the auto-update pass that serves marketplace plugins in general. Claude Code runs the command again on three occasions:

| Trigger | Kind of run |
| :- | :- |
| You install or update the plugin | Explicit, every time |
| Shortly after a session starts | Background, once per session for each enabled command-sourced plugin |
| At startup or on `/reload-plugins`, when an enabled plugin's installed version is missing from the plugin cache | Background |

The once-per-session run ignores two controls that people might expect to stop it: the marketplace's auto-update setting and `DISABLE_AUTOUPDATER`. The variable that does apply is `CLAUDE_CODE_DISABLE_NONESSENTIAL_TRAFFIC`. Setting it skips both background runs, yet an explicit install or update still executes the command.

A run can also change the live session. If the hashed output differs from before, Claude Code installs the result as a new version and reloads it in the running interactive session. One case holds that back. When reloading would invalidate the session's prompt cache, the session stays on the old version until you run `/reload-plugins --force`.